"Try fixing with Claude" is a button that appears near the error message when a Claude artifact generates an error. An artifact is something Claude makes beside the conversation, such as a dashboard, document, or small interactive tool. Clicking the button copies the error details into a new message. You then send that message, and Claude diagnoses the issue and suggests a fix. Claude attempts the repair, but success isn't guaranteed, and some errors need more troubleshooting.